**The `hillclimb` bill next to the monthly saving**

`hillclimb`, the Claude API skill's configuration search, is not free to run. Anthropic's first tau2-bench retail search, on September 6, 2026, used $179 USD for evaluation runs and another $228 USD for the search's own tokens. In exchange, moving from Claude Opus 5 at default effort to Claude Sonnet 5 at `low` took the agent's tokens from $0.135 USD to $0.047 USD per task. Multiplied by 10,000 conversations a month, that is about $1,350 USD before and $470 USD after.